**Lab exercise: pinning one session to US inference (Claude Managed Agents beta, Python SDK)**

An inference geo is the geography that serves a session's model requests. In this exercise the agent's model has no geo pin, and the goal is a single session whose requests go to US inference. The variables `client`, `agent` and `environment` already exist.

```python
session = client.beta.sessions.create(
    agent={
        "type": "agent_with_overrides",
        "id": agent.id,
        "model": {"id": "claude-opus-5-6", "inference_geo": "us"},
    },
    environment_id=environment.id,
)
print(f"Inference geo: {session.agent.model.inference_geo}")
```

*Observation 1.* The model `id` is written out even if the agent already uses `claude-opus-5-6`. A `model` override takes the place of the agent's whole `model` object, so nothing from the old object fills in the gaps.

*Observation 2.* The printed value is an echo of the pin. The response's `agent` object holds the resolved configuration, while `session.agent.id` and `session.agent.version` still point to the base agent.

*Observation 3.* The geo is checked at creation time against the workspace's `allowed_inference_geos`.

*Variation A.* Take an agent whose model does have a pin, and send a `model` override without `inference_geo`. The pin is cleared for that session, which then follows the workspace's `default_inference_geo`.

*Variation B.* Take an agent with its own `effort` setting and run the code above. The setting is not carried over, and the session uses the default effort level of `claude-opus-5-6`. To choose a level, put `effort` inside the override's `model` object next to `id`. A level that the model doesn't support produces a 400 error.

On Amazon Bedrock, most session-creation samples need changes and some session features don't apply.